`brew uninstall --cask` removes a Homebrew install of Claude Code on macOS:

```bash
brew uninstall --cask claude-code
```

If you installed the `claude-code@latest` cask, substitute that name for `claude-code`. On Windows, `winget uninstall` removes a WinGet install:

```powershell
winget uninstall Anthropic.ClaudeCode
```

These commands clear extra copies when a machine has multiple Claude Code installations, of which only one should remain, preferably the native install.